**Asking for a file and for other input at once**

Claude refuses an upload request from an MCP connector when that request also asks for other input. A server that wants a user's file, using the experimental `io.modelcontextprotocol/files` extension, answers the first tool call with an `input_required` result that lists upload targets. The field to omit from that result is `inputRequests`. A valid request looks like this:

```json
{
  "result": {
    "resultType": "input_required",
    "requestState": "...",
    "_meta": {
      "io.modelcontextprotocol/files": {
        "uploads": [
          {
            "fileId": "file-1",
            "url": "https://upload.example.com/u/01JD3V7K2M?sig=...",
            "headers": { "Content-Type": "application/pdf" },
            "credentials": "omit"
          }
        ]
      }
    }
  }
}
```